A data analyst at a bike-rental company suspects that two versions of the bookings table no longer have the same columns, and she also needs a few rows corrected as one all-or-nothing change. Her data lives in a Neon project.

With the Neon connector added to Claude, she can handle both jobs in conversation. The connector runs SQL and transactions on Lakebase Postgres, which covers the grouped correction, since a transaction applies a set of statements together. It also inspects table schemas, meaning the structure of columns in a table, and diffs them, meaning it shows how two schemas differ. Among its tools are describe_table_schema and compare_database_schema. She phrases each request in natural language, and Neon's listing in the Claude marketplace says she should always review and authorize an action before it is executed.